# Troubleshooting: New Hooks Don't Take Effect in a TypeScript Agent SDK Session

**Symptom.** A client sends `hooks` to a Claude Code session that is already running, and the new hooks never fire.

**Diagnosis.** Look at `hooks_applied` on the initialize response, `SDKControlInitializeResponse`, which is the type that `initializationResult()` returns. The TypeScript Agent SDK delivers hooks inside the `initialize` request, which it sends when the session starts and resends with each `reinitialize()` call. `hooks_applied` reports whether Claude Code registered the hooks in that request.

| What you see | What happened |
| :- | :- |
| `true` on the session's first initialize | The hooks were registered. |
| `true` on a repeated initialize over the CLI's stdin | The hooks were registered and replaced the ones registered earlier. |
| `false` | A repeated initialize went to a remote session, and Claude Code ignored the hooks. |
| Field missing | The request carried no hooks, or the SDK is older than v0.3.238. |

**If the value is `false`.** This is intended. A second client that joins a remote session can't replace the hooks that the first client registered, so the first client's hooks stay in place.

**If the value is `true` but older hooks stopped firing.** A repeated initialize over stdin replaces the earlier set rather than adding to it. The new request has to carry every hook you still want.

**If the field is missing although you passed hooks.** Check the SDK version. Before Agent SDK v0.3.238, the response never included `hooks_applied`, and Claude Code ignored `hooks` on every repeated initialize, whichever way it arrived. Upgrading to v0.3.238 or later gives you the field and the stdin replacement behavior.